**We use SCIM with Claude and suspend accounts during offboarding. Does that suffice with Claude-issued auth?**

No. With directory sync (SCIM), Claude removes a member when your directory deletes them. It doesn't remove them when the directory only suspends them or marks them inactive. This matters because Claude-issued auth, the beta identity source for Enterprise-managed auth on Team and Enterprise plans, signs people in to connectors based on organization membership alone. After someone departs, check your Claude member list and confirm they no longer appear. Remove them from each connected service as well, before their email address is reused.